When a Claude Code preference for diffs, clipboard copying, Chrome, agent view or the IDE extension has no effect, check which file holds it. An entry in `settings.json` does nothing for these options, whether that is the user file `~/.claude/settings.json` or the project file `.claude/settings.json`. Claude Code reads them only from `~/.claude.json`, the global config file. The keys involved are `diffTool`, `copyOnSelect`, `copyFullResponse`, `claudeInChromeDefaultEnabled`, `defaultToAgentsView` and `autoInstallIdeExtension`, so move each one into `~/.claude.json` for it to apply.